**Q: I assume the Bubble AI Agent edits my app the moment I ask, and only touches the UI. Correct?**

A: No on both counts. In Bubble's no-code editor, the Claude-powered Bubble AI Agent proposes changes, you approve them, and then the edits are applied. Its reach also extends beyond the interface. The agent can access broad editor functionality, from the built-in issue checker, which is similar in spirit to a type-checker on source code, to the full range of Bubble components and workflows. With that access it can generate complete user interfaces, data schemas and executable logic. All of it stays visually editable afterward with Bubble's point-and-click tools.